Mariana runs a language school whose connector sends learners to its web app and its help site. For her Claude Connectors Directory submission she began a spreadsheet of forty full lesson URLs, then considered replacing them all with the bare domain to cover everything.

Neither approach matches how the allowed link URIs list works. That list declares destinations for which Claude skips the **Open external link** prompt when a connector uses `ui/open-link`. An HTTPS origin entry is matched on scheme and hostname only; paths, ports, and query strings are ignored, so individual lesson URLs add nothing. Subdomains aren't implied, however, so the bare domain doesn't cover them. With `example.com` standing in for a domain her school owns, she lists each host:

```
https://example.com
https://app.example.com
https://docs.example.com
```